A consulting firm's reporting script finds an employee with skill activity under `sessions` on a day when that employee had no session. The developer suspects a bug in the data loader.

This result is expected in List User Activity of the Claude Enterprise Analytics API, where `chat` and `sessions` are the objects in `chat_cowork_unified_metrics`. Under the rule announced on November 20, 2026, which reaches chats gradually, skill and plugin use counts in `sessions` even on a day with no session.

A session runs from the first time on a UTC day that Claude successfully runs a Bash command, creates a file, or edits a file, until that day ends. Tool actions and file edits count in `sessions` during that span, so `action_count` and `file_edit_count` can be higher or lower than before. Artifact counts can move between `chat` and `sessions`.